A team builds a study assistant for university biology students. Now and then an ordinary homework question comes back from the Claude API with `stop_reason` set to `refusal`, meaning Claude declined it. Their stopgap is a button that asks the student to try again later, and they want the app to get an answer on its own.

For a benign request that was declined, the remedy on Claude Platform is to retry it on a different model. Three routes lead there. One is server-side fallback. Another is client-side fallback, whose middleware handles only calls to the beta Messages methods. The third is the team's own code, which detects the refusal, sends the request to a second model, and keeps the conversation on that second model.

With any of the three, the declined homework question gets a second attempt on another model.